The follow-up component is one part of Meeting Memory by Grain, a plugin in the Claude marketplace. Its listing says that follow-up drafts sendable work product from Grain meetings. Seven forms of that work product are named: a follow-up email, a client recap, an internal update, a brief, a decision log, an evidence pack and a ticket.